`name`, `description`, `oauth_scope`, `token_lifetime_seconds` and `attributes` all appear in the federation rule object returned by the Claude API's beta Update Federation Rule endpoint. A federation rule binds an external OIDC identity to Anthropic. Here `name` is a slug, `token_lifetime_seconds` is a number, and `attributes` maps names to strings. Although the placeholder response below shows an entry, `attributes` is not yet supported, and an update sending any non-empty value is rejected with 400. The endpoint needs an `org:admin` OAuth access token and does not accept Admin API keys.

```json
{
  "attributes": {
    "foo": "string"
  },
  "description": "description",
  "name": "prod-deploy-pipeline",
  "oauth_scope": "oauth_scope"
}
```